A backend engineer uses Claude Code at home on her Max subscription and at work through Amazon Bedrock. She also runs a side project on the API. Over the holidays her home sessions last longer, while the other two look unchanged.

The Holiday 2026 usage promotion, running from December 21, 2026 at 11am PT to January 3, 2027 at 4pm PT, applies everywhere a plan's limits apply. That includes Claude on web, desktop and mobile, and Claude Code used under her plan. It doesn't apply to the API, to usage credits or to other credits. It also doesn't apply when Claude or Claude Code is used through Amazon Bedrock, Claude Platform on AWS, Google Cloud or Microsoft Foundry. Only her home use, which draws on the Max plan's limits, counts half as much.